**Do I have to go get a token when the MCP tunnel renewal log tells me setup needs to run? We brought our own CA. This is Claude Enterprise.**

With your own certificate authority (CA), you don't need one. When the renewal log shows `run init first` or `setup did not finish the change to a new CA`, setup has to run before you retry, and the method depends on who created the CA:

* **You created it:** run setup again, which needs no token.
* **The setup component created it:** run setup with a new token.

Afterward, run the renewal again. If that second run skips, that's expected when setup has already issued a new certificate.